An IT technician sets up an office workstation from a minimal Ubuntu image on x86_64. Claude chats normally in the desktop app, but Cowork, the app's area for longer agentic work, reports "Cowork requires QEMU".

In the Linux beta of the Claude desktop app, Cowork runs tasks in a virtual machine, which needs QEMU and UEFI firmware. `apt install claude-desktop` installs these as recommended packages, but minimal images that skip recommended packages, and installs made with `--no-install-recommends`, leave them out. The message shows the `apt install` command to run. The packages are:

- x86_64: `qemu-system-x86`, `ovmf`, `virtiofsd`
- arm64: `qemu-system-arm`, `qemu-efi-aarch64`, `virtiofsd`

Ubuntu 22.04 has no `virtiofsd` package, and the app uses a bundled copy there. After installing the packages, the technician restarts the app, because it checks requirements only at launch.